**Q: Where do I get the hash for a conflict-checked memory edit in Python? Do I run SHA-256 on the text myself?**

You can take it straight from the memory object. In Claude Managed Agents memory stores (beta), the memory you read has a `content_sha256` field, and that value goes into the `precondition` argument of update:

```python
client.beta.memory_stores.memories.update(
    memory_id=mem.id,
    memory_store_id=store.id,
    content="CORRECTED: Always use 2-space indentation.",
    precondition={"type": "content_sha256", "content_sha256": mem.content_sha256},
)
```

Here `mem` is the memory as you read it and `store` is its memory store. The precondition has a `type` of `"content_sha256"` plus the hash itself. The new content is written only while the stored hash matches `mem.content_sha256`. If a concurrent write changed the memory first, re-read it and try again against the current state.